# Repository errors in the Claude Tag API

The Claude Tag API is a beta for Claude Enterprise organizations only, and requests carry the header `anthropic-beta: experimental-claude-tag-2026-10-21`. A Bundle, which holds instructions, repositories, plugins, credentials and domain entries, grants repository access through two lists. The `repositories` list grants write access, and `read_only_repositories` grants read-only access. Repository errors have status `400` and come from requests with an added entry, meaning one that isn't in the same list in a current read. The code appears in `error.details.error_code`.

Two of the codes mirror each other. When you send only `repositories` and an added entry covers a repository that the Bundle holds as read-only, the API answers `repository_read_only`. Sending `read_only_repositories` as well gives write access, while dropping the entries named in `error.details.repositories` keeps the read-only level. In the opposite case, you send only `read_only_repositories` and an added entry names a repository that the Bundle can write to. That produces `repository_writable`. Include `repositories` too to make it read-only, or drop the listed entries to keep write access.

A third code concerns names. If an added entry is the former name of a renamed repository, the API returns `repository_renamed`. The name to use is in `error.details.current_names`. Substitute it and send the list again.

Size is the subject of `repository_limit_exceeded`, which has two causes. A list to which the update adds an entry can hold at most 1000 entries. The Bundle also can't hold access in more GitHub accounts, or to more repositories in one account, than a Bundle is allowed. Send a list within the limits. An entry of the form `owner/*` in `repositories` grants a whole GitHub organization.